During a code review, a senior engineer at a game studio looks at a colleague's Terraform file that defines where their agents' credentials are stored. The file sets only a name, and she wonders what else could be configured and what type each setting takes.

The file uses `anthropic_beta_vault` from the Anthropic Terraform provider (public beta), a resource for a vault that stores credentials for use by agents during sessions. Beyond the required `display_name`, it accepts three optional arguments:

- `betas` is a List of String. It holds additional values to send in the `anthropic-beta` header.
- `deletion_protection` is a Boolean. It decides whether Terraform refuses to destroy or replace the vault, and it defaults to `true`.
- `metadata` is a Map of String. It attaches arbitrary key-value pairs to the vault.

Since all three are optional, her colleague's name-only file leaves out nothing that is required.